**Q: What should I actually ask Claude when I hand it an inherited spreadsheet? "Explain this" feels too vague.**

Claude Academy's example prompt, written for an inherited SaaS revenue model, is a good template. It begins by directing Claude to the documentation already present: the Legend tab and a few cell comments. Next it asks three questions: how the four tabs connect, what the seasonality adjustment and CAC Payback formulas are really doing, and what important logic is undocumented. Then come the deliverables. It requests visual elements (data bars on the margins, or a column showing growth from baseline), comments explaining complex formulas, and an extension through Q3 2026 that follows the original author's patterns. Swap in your own tabs, formulas and dates.